If the file for an eligibility list version has been retired, the Claude API responds with HTTP status 404, and the caller recovers by listing the versions again with `GET /v1/user_profiles/eligibility_lists` and then downloading the newest. A `details` value of type `BetaEligibilityListFileRetiredErrorDetails` accompanies the response. The beta Eligibility Lists error code that marks this case is `eligibility_list_file_retired`:

```
error_code: "eligibility_list_file_retired"
details: BetaEligibilityListFileRetiredErrorDetails
  error_code: "eligibility_list_file_retired"
```